**Q: Last month's post listed our mini-split at USD 2,400. Can Claude just reuse that figure when the social-content-engine skill writes a new post?**

It is told not to. In Anthropic's small-business plugin, the social-content-engine skill has Claude read the Shopify field `variants[].price` fresh for every post that names a number, never restating a price from memory. The skill's gotchas file gives two reasons. Prices change between sessions, so a number carried over from an earlier run is routinely stale on a long-lived calendar, and a wrong price in a public post cannot be quietly fixed once people have seen it. If the Shopify connector does not return a price, Claude is to say the price is unavailable and ask you.